Rafael, a senior engineer, has written guidelines on weighing trade-offs when tuning slow database queries: what to look at first and when a rewrite is worthwhile. He already has Claude Code running a linter automatically on every save, and he wonders whether the same mechanism can carry his guidelines.

That mechanism is a hook, an automated operation that fires on events such as file saves or tool calls. Hooks suit checks and side effects. Rafael's material is something else, namely advice meant to shape how Claude thinks through a problem.

In Claude Code, skills are the right choice over hooks for knowledge that informs how Claude handles requests and for guidelines that affect Claude's reasoning. A skill is request-driven and loads on demand. Rafael writes his guidelines as a skill, and its instructions join the conversation when Claude matches a query-tuning request to it.